Anthropic's commitment not to store prompts and responses at rest after a Claude API response, known as legacy zero data retention (Legacy ZDR), does not govern what another company's service does with data it processes. That service might offer something comparable, or it might not, and reading its data handling practices is the way to find out. Websites, tools, and other services of this kind are what the Legacy ZDR exclusions call third-party integrations.